**Matching an MCP goal to a Claude Code mechanism**

The goal determines which control an administrator picks in Claude Code. If everyone should run one fixed set of MCP servers, the tool is a file named `managed-mcp.json`. Should users receive organization-supplied servers and still keep adding their own, the managed setting `managedMcpServers` fits. When users go on configuring servers but their choices need filtering, an allowlist in `allowedMcpServers` or a denylist in `deniedMcpServers` does that work.